A music-licensing search tool calls Claude through Amazon Bedrock, and its team has drafted an internal questionnaire for deciding which record labels get no-retention handling. Then someone finds a message from Anthropic saying that the company's customers apply to Anthropic directly.

That message changes the process. A company that Anthropic has told this follows "Let end customers apply for zero data retention" instead of the usual route for offering zero data retention (ZDR).

On Amazon Bedrock, the questionnaire is set aside, because the company doesn't check eligibility itself. It sends each end customer, here each label, an enrollment link and then checks for approval. A label is eligible only after Anthropic approves it, so one that has received its link but has no approval yet is not eligible. This route applies only when Anthropic has said so.